**The multi-tool agentic loop in Anthropic's agent tutorial (Python)**

The multi-tool agentic loop is the version of Anthropic's calendar agent that offers Claude two tools. Its Claude API requests include no `tool_choice` argument. For each `tool_use` block in a response it builds one `tool_result`, collects them in a `tool_results` list, and appends the list as one user message.

```python
tool_results = []
for block in response.content:
    if block.type == "tool_use":
        result = run_tool(block.name, block.input)  # your own tool code
        tool_results.append({"type": "tool_result", "tool_use_id": block.id,
                             "content": json.dumps(result)})
messages.append({"role": "assistant", "content": response.content})
messages.append({"role": "user", "content": tool_results})
response = client.messages.create(
    model="claude-opus-5-6", max_tokens=1024, tools=tools, messages=messages
)
```